A business school student writing about founder motivation is looking for a company that grew out of a frustration its creators had at their own jobs. Circleback, the meeting intelligence platform built on Claude, fits. Kevin Jacyna and Ali Haghani founded it after seeing critical information captured less effectively than it could have been. In Anthropic's case study, Jacyna recalled: "As a software engineer, I'd call someone who understood a problem, get the context I needed, but then lose critical details after we hung up. Meanwhile, critical information was constantly disappearing into Slack threads across the organization." His account names two separate losses: details that vanished once a call ended, and information buried in chat threads.